**`claude --version`**

`claude --version` confirms that Claude Code is working after you install it. Run it in a new terminal window:

```bash
claude --version
```

A working installation prints a version number such as `2.1.211 (Claude Code)`. If the command fails with `command not found` or `not recognized`, verify your PATH. Other errors call for installation and login troubleshooting.